**Where do the extra metrics show up once I've run an eval made with `/claude-api build-eval`? Only in the report?**

They appear in two places. The side-channel metrics that you picked for your Claude app (per-case measurements such as latency, tool-call count or cost) are saved as `perf_fields` in `_state.json`. Each one shows as a column in the full viewer of the eval report, and also as a column in hillclimb's status table. Hillclimb is the later stage in which you run rounds of improvement against the same eval.

Suppose you picked latency and output length for a summarizer. You would see those two columns when reading the report's full viewer and again in the status table. A metric that you didn't pick has no column in either place.